After an upgrade, Tomás found that his Bedrock setup for Claude Code deserved a second look. His model variable held an ARN, the Amazon resource name of the model, with the slash written as `%2F`, and his startup script set `DEBUG=true` to capture traffic.

Claude Code 0.2.125 changed both. As a breaking change, a Bedrock ARN passed to `ANTHROPIC_MODEL` or `ANTHROPIC_SMALL_FAST_MODEL` should no longer contain an escaped slash, so Tomás replaces each `%2F` with a plain `/`. The same release removed `DEBUG=true` in favor of a new setting that logs all requests:

```bash
ANTHROPIC_LOG=debug claude
```

With the ARN unescaped and the log variable swapped, his configuration matches what 0.2.125 and later versions expect.